**I've got an Admin API key, so I can use it to attach a workspace to a service account, right?**

No. The Claude API's beta method Add Workspace To Service Account (`POST /v1/organizations/service_accounts/{service_account_id}/workspaces`) does not accept Admin API keys. It requires an OAuth access token with the `org:admin` scope, and there are two ways to get one. You can log in from the command line:

```bash
ant auth login --scope org:admin
```

Alternatively, the token can come from a workload identity federation (WIF) rule. Whichever route you choose, send the resulting token as the bearer credential in the `Authorization` header of your request.